Marcus works in marketing and uses Cowork on his own machine through the Claude desktop app. IT announces a lockdown on how plugins get loaded, and he asks whether the skills he relies on for campaign briefs will disappear.

The policy is the managed Claude Code setting `disableSideloadFlags`. Once it is deployed to a device through MDM, OS-level policy or a managed settings file, the desktop app no longer passes the plugins it manages, such as those synced from claude.ai or deployed by the organization through the app, to Cowork sessions on that machine. His skills survive, however: the skills inside those plugins and the skills enabled for his claude.ai account stay available.

Marcus should check his app version. Before Claude Desktop v1.44121.0, these Cowork sessions failed at startup instead.